Choosing an Allotrope Simple Model (ASM) document for an instrument field starts with its subject. Raw instrument output belongs in `measurement-document`. Temperature, humidity and similar environmental conditions belong in `device-control-document`, and configurable instrument parameters in `device-control-aggregate-document`. A sample's ID, name, type or batch belongs in `sample-document`. Facts about the instrument itself divide in two, with software and files in `data-system-document` and hardware specs in `device-system-document`. These routes are branches of the decision tree in the field classification guide of the Bio-Research plugin's instrument-data-to-allotrope skill.